An online furniture shop writes product descriptions with Claude Sonnet 4.6. After a developer changed the client's region from `"global"` to `"us-east5"`, the same workload began costing more, and she is looking for the reason.

The endpoint type affects the price on Claude Models on Google Cloud (Google managed). For Claude 4.5 and later models, multi-region endpoints (`"us"` or `"eu"`) and regional endpoints (one named region, such as `"us-east5"`) cost 10 percent more than global endpoints. For regional endpoints, the premium reflects infrastructure costs for dedicated regional capacity.

Moving to `"us"` would therefore keep the same premium. If the shop is flexible about where requests are processed, returning to the global endpoint removes it. In the Python SDK:

```python
from anthropic import AnthropicVertex

client = AnthropicVertex(project_id="MY_PROJECT_ID", region="global")
```

Google Cloud issues the invoice, and its Generative AI pricing page lists the prices.